**Repointing a Claude Tag channel resource at a different Slack channel**

*Q: We're moving incident chat to a new Slack channel. I figured I'd edit `channel_id` in my existing Claude Tag Terraform resource and treat it like a rename. Safe?*

Don't do it. Changing `slack` on an `anthropic_beta_claude_tag_slack_channel` resource to a different channel is a channel replacement, which is far more destructive than a rename.

When the resource's deletion protection is off, the replacement removes the original channel from Claude Tag and deletes that channel's sessions and memory. There is no undo. Treat the `workspace_id` and `channel_id` pair in `slack` as fixed once the resource exists. This concerns Anthropic's Terraform provider, which calls the Claude Tag API, a beta for Claude Enterprise organizations.